Natural writing, instruction following and voice consistency across long-form content are the areas where Claude's Opus model (version not given) consistently outperformed, according to Alex Halliday. His company tests models with a quality framework of its own that weighs four things: structure, accuracy, information gain and discoverability. On the dimensions most important to marketing content, Claude repeatedly came out on top in that internal benchmarking. The company is AirOps, a marketing content platform where Halliday is CEO.